Terminal49's plugin for Claude is not limited to container tools. Its Claude marketplace listing, which presents it as a way to track ocean shipments and containers, shows six further tools:

```
get_shipment_details
list_shipments
list_tracking_requests
get_supported_shipping_lines
list_parties
search_docs
```

Two of these names refer to shipments, and the other four refer to tracking requests, shipping lines, parties and docs. With the seven container tools, they bring the plugin's total to 13.